**Q: Claude org API, SpendLimit object: what unit is the money in, and what format are the timestamps?**

The unit comes from the `currency` field, a string holding the ISO 4217 code of the organization's billing currency. That currency is the unit for the limit's `amount`, which is expressed in the currency's minor unit (cents for USD).

A `SpendLimit` object carries two timestamps, both RFC 3339 datetime strings with the format `date-time`. The `created_at` field records when the spend limit was created, and `updated_at` records when it was last modified. To read a limit's value correctly, interpret `amount` together with `currency`; to tell when it last changed, read `updated_at`.